**I figured the extra-long batch output beta was reserved for Opus. We'd like it on something cheaper. Out of luck?**

You have options outside Opus. The beta raises the limit to 300k output tokens on the Message Batches API when you send the `output-300k-2026-03-24` beta header, and it covers nine models in three families:

| Family | Supported versions |
| :-- | :-- |
| Claude Opus | 4.6, 4.7, 4.8, 5, 5.5 |
| Claude Sonnet | 4.6, 5, 5.5 |
| Claude Haiku | 5.5 |

Claude Haiku 5.5 and the three Sonnet versions are the non-Opus choices. Check the exact version before you plan around it: Claude Sonnet 5.6, Claude Opus 5.6 and Claude Fable 5.2 don't appear on this list. The beta applies to batches, not to synchronous Messages API requests.